**Question:** I remember context editing on the Claude API clearing thinking blocks from day one. My coworker says it started out with tool results only. Who's right?

**Answer:** Your coworker. Context editing, a set of strategies that manage conversation context automatically, launched in beta on September 29, 2025. That initial release supported clearing older tool results and tool calls when a conversation approached token limits. Thinking blocks came about a month afterward: on October 28, 2025, context editing was expanded with thinking block clearing, which manages thinking blocks automatically and carries this identifier:

```
clear_thinking_20251015
```

The digits in the name may be behind the mix-up. They read like October 15, but the addition was announced on October 28, 2025.